An F1 of 0.75–0.85, with recall at 0.70–0.85 and precision at 0.80–0.90, is what `claude-haiku-4-5` scored on extracting entities against a hand-labeled gold set. Model non-determinism makes scores shift between runs, so the figures are published as indicative ranges. They form the entity row of the expected baseline in the README for the claude-cookbooks knowledge graph evaluation from Anthropic.